Mistakes in a Claude Enterprise role-based permissions setup affect fewer people when only one team or department is moved to the "Custom" role first. The admin checks that this pilot group's feature access matches its groups and roles, returns anyone with a problem to their earlier role while fixing it, and widens the migration after confirming the result. Anthropic recommends this staged migration, or gradual rollout, on both migration paths.